**Time-limited sharing and ownership transfer in Google Drive**

Access that ends on a date is available only for `user` and `group` permissions, and never for the `owner` role; the other two types, `domain` and `anyone`, cannot carry it. The end time is an RFC 3339 value in `expirationTime`. Handing a file to a new owner takes both `role=owner` and `transferOwnership=true`. Besides `owner`, the roles are `organizer`, `fileOrganizer`, `writer`, `commenter` and `reader`. These are the `type` and `role` rules for Google Drive API v3 permissions in the google-drive-api skill of Anthropic's claude-tag-plugins.